`stream.get_final_message()` in the Anthropic Python SDK supplies the response whose `stop_reason` reveals a streaming refusal. This Messages API example prints text from `claude-opus-5-6` as it arrives. On a refusal it pops the user turn and shows a notice, and otherwise it appends the assistant's content.

```python
client = anthropic.Anthropic()
messages: list[anthropic.types.MessageParam] = [
    {"role": "user", "content": "How do I prevent buffer overflows in C?"}
]

with client.messages.stream(
    model="claude-opus-5-6",
    max_tokens=1024,
    messages=messages,
) as stream:
    for text in stream.text_stream:
        print(text, end="", flush=True)
    response = stream.get_final_message()

if response.stop_reason == "refusal":
    messages.pop()
    print("\n[This response was stopped. Try rephrasing your message.]")
else:
    messages.append({"role": "assistant", "content": response.content})
```